**Can a StopFailure hook in Claude Code return a decision?**

*I've been trying different exit codes on my `StopFailure` hook, hoping one of them makes Claude Code honor the JSON I print. So far nothing. Which code am I missing?*

None of them will do it. `StopFailure` is one of the events that discard hook output, and on those events Claude Code ignores your JSON regardless of the exit code, so switching between 0, 1, and 2 makes no difference to whether the JSON is honored. There is one carve-out: side-effect fields like `terminalSequence` still fire. You can keep printing such a field from the hook, but the remaining JSON fields have no effect on this event.